**Is the Anthropic Python SDK 1.x a drop-in replacement for 0.x?**

*My service calls Claude through a 0.x release of the Python SDK. I figured I'd bump the version and redeploy without touching code. Safe?*

Don't assume so. Going from 0.x to 1.x of the Anthropic Python SDK brings breaking changes, and it also sets a new minimum Python version. Before you upgrade, read `https://github.com/anthropics/anthropic-sdk-python/blob/main/MIGRATION.md`. It lists the breaking changes with before/after code, states the minimum Python version that 1.x needs, and gives the upgrade command. Check your service's interpreter against that minimum, compare your calls with the "before" snippets to see what needs rewriting, and use the command from the guide to upgrade.